# Decision guide: which environment variable to set in Claude Code 2.1.346

Several changes in Claude Code 2.1.346 come with an environment variable. Start from the outcome you want.

**You want system prompts in your traces.** Use `OTEL_LOG_SYSTEM_PROMPTS`, added in this release and off by default. It puts custom and appended system prompts on OpenTelemetry trace spans, the individual records within a trace, in terminal and SDK sessions.

**You want to see which tools the model was offered.** Use `OTEL_LOG_TOOL_DETAILS`, which now also writes those tool names to trace spans.

**You use an LLM gateway and want the app name omitted.** Requests through a gateway now carry `cc_entrypoint`, the name of the Claude Code app in use, in `metadata.user_id`. To leave it out, set:

```
CLAUDE_CODE_ATTRIBUTION_HEADER=0
```

**You are on Windows and want the quicker PowerShell start disabled.** The release improved how soon PowerShell commands start on Bedrock, Vertex and Foundry, and with telemetry off. To turn that off, set:

```
CLAUDE_CODE_DISABLE_SHELL_HEAD_START=1
```

**You use Bedrock on AWS GovCloud and don't want long file writes shown in progress.** Where `ANTHROPIC_BEDROCK_BASE_URL` names the GovCloud host, long file writes now appear as they're made. To turn that off, set:

```
CLAUDE_CODE_ENABLE_FINE_GRAINED_TOOL_STREAMING=0
```

The three opt-out variables take different values. The attribution and streaming variables are set to `0`, and the PowerShell variable, whose name contains `DISABLE`, is set to `1`.